Choosing the fastest agent configuration that still meets a developer's own quality bar takes measurements of both speed and correctness. One notebook in anthropics/claude-cookbooks tracks time to first token, task time and accuracy while going through the latency levers on an agent. Found at `latency_optimization/latency_optimization.ipynb`, it appears in the Claude Cookbooks table of recipes as Latency optimization.